Browser use and computer use have SDK classes that link them to a browser or desktop of your own. For Claude Fable 5.2 and Claude Mythos 5.2 on Amazon Bedrock, those classes are not something to rely on: Anthropic's docs list neither model on Bedrock for them. A project that needs the classes with one of these models should not assume that a Bedrock deployment, which runs on `bedrock-runtime`, will work.